Tomás leads a small team that builds on Infrahub, and his list for the month is mixed. One colleague has to write a schema, another needs to review the state of the team's repository, and a new hire keeps asking what the basic ideas mean. He wants to know whether a single add-on for Claude Code can cover jobs this different.

The Infrahub plugin for Claude Code, which supports developing on top of Infrahub, includes skills in ten areas: schemas, objects, checks, generators, transforms, menus, data analysis, repo auditing, concept teaching, and ecosystem issue reporting.

Each item on Tomás's list lines up with one of those areas. The schema work falls under schemas, the repository review under repo auditing, and the new hire's questions under concept teaching. The plugin is listed at https://claude.com/marketplace/plugins/infrahub.